A technical writer has one skill, a single `SKILL.md` file describing her company's release-note style, and wants to hand it to colleagues as a Claude Code plugin. She is about to build a nested folder structure just to hold that one file.

She can skip the nesting. Claude Code 2.1.142 (May 14, 2026) began surfacing a plugin as a skill when it has a root-level `SKILL.md` and no `skills/` subdirectory. She places `SKILL.md` at the top level of the plugin and does not create a `skills/` folder. Both conditions were part of the change: the file sits at the root, and the `skills/` subdirectory is absent. Colleagues who install her plugin need version 2.1.142 or later for this layout to show up as a skill.